A Hindi-speaking shop owner on the Pro plan talks to Claude on her phone every day about stock and supplier messages. She likes the feature and wonders whether her spoken input could help make it better, since non-English support is still in beta.

It can, if she opts in. With dictation in Claude for iOS or Android, which converts speech into a text prompt, the default is that Anthropic deletes the audio recording after conversion and keeps the prompt as text in chat history. Users on the Free, Pro, Max, and Ultra plans can choose to share their dictation recordings with Anthropic instead, to help improve both dictation and voice mode, Claude's full spoken conversation feature. Her Pro plan qualifies. The Claude Help Center article "Share your voice recordings with Anthropic" at https://support.claude.com/en/articles/17644704 explains the option.